**Briefing: how the commercial-legal plugin keeps matters apart**

**Subject.** The `matter-workspace` skill in the commercial-legal plugin of Anthropic's claude-for-legal GitHub repository stores each engagement in its own workspace folder. This briefing covers the rules that support that separation.

**When the rules apply.** Matter workspaces start out disabled, and in-house users work at practice level only. Private-practice users get them at cold-start, the plugin's first-run interview. They can also be turned on by editing `## Matter workspaces` in the practice-level `CLAUDE.md`, the file that holds the practice profile.

**Reading across matters.** The skill instructs Claude never to do this unless `Cross-matter context` is `on` in that same `CLAUDE.md`.

**Confidentiality levels.** The intake interview for a new matter assigns one of three levels: standard, heightened or clean-team. Heightened prompts extra care in cross-matter settings. The same interview classifies the matter as a vendor MSA, customer agreement, NDA, SaaS subscription, amendment, renewal or other.

**Slug checks.** Every matter is identified by a slug in lowercase with hyphens, for example `acme-msa-2026`, `zenith-renewal` or `vendor-xyz-nda`. When a user runs `/commercial-legal:matter-workspace new <slug>`, Claude is to check two places, `matters/<slug>/` for open matters and `matters/_archived/<slug>/` for closed ones. If the name is found in either, Claude is to ask the user to choose a different slug.

**Confirmation before changes.** The skill's instructions end with a step that follows every subcommand's dispatch: Claude shows the user what changed and confirms before writing.